An entry in `inferenceModels`, the model list of Claude Desktop on third-party (3P), is where an administrator declares a larger context window for a model. The declaration matters because a session compacts a long conversation to stay within the window it assumes for the model, even when the provider accepts more. If the deployment accepts 1M-token requests for a model that sessions assume 200K tokens for, the entry can declare the larger window. This should be done only for a model that accepts the larger requests.